**Q: I've got two projects: a long refactoring agent, and a job that checks thousands of unrelated case files. Same two-model Claude setup for both?**

Probably not, because the shape of the work picks the strategy. The refactoring agent does serial work that is hard only in spots, with many turns between a few real decisions. That fits an advisor, where a smaller Claude model runs the loop and consults a frontier model on demand.

The case-file job fans out. Work spread across genuinely independent files, documents or cases fits an orchestrator, where the frontier model runs the loop and delegates the bulk work. The fit is strongest when the material exceeds one context window. Confirm that the cases really are independent before choosing that design.